Markifact's Google Business Profile MCP is the integration behind the Claude marketplace plugin Google Business Profile by Markifact. According to its listing, it replies to reviews, publishes posts and photos, and updates hours and business details on a Google Business Profile. These actions do not go through automatically: the listing states, "Every change waits for your approval," so the user confirms each reply, post, photo or edit before it is applied.